An IT help desk uses an agent that opens tickets through a tool call. After the team restored a database backup on its self-hosted Claude Managed Agents deployment, a technician noticed two identical tickets for the same broken printer and suspected a bug in the ticketing tool.

The restore can explain the duplicate. In self-hosted Claude Managed Agents, unfinished turns run again after a database restore. Because the turn runs a second time, its tool calls can repeat. If the agent's turn had already called the ticket tool and was unfinished, the rerun can call that tool again.

A team planning a restore should therefore expect repeated tool calls from unfinished turns. For the help desk, that means looking through tickets created after the restore and closing any that repeat an earlier request.